**Q: I searched CloudTrail in the region where I normally work and found no sign of Anthropic touching our roles. Is the integration even running?**

You may be looking in the wrong region. With customer-owned storage on Amazon S3 for Enterprise Frontier Safeguards (in beta), AWS CloudTrail records a call in your account each time Anthropic assumes one of your IAM roles. Those records are in **Event history** in `us-east-2`. Event history displays one AWS region at a time, so switch the region selector to `us-east-2` and search again. You don't have to configure anything for these records to exist, and Event history keeps them for 90 days.